A missing date, term or value on a material contracts disclosure schedule is to be flagged, and Claude is told not to fill the gap with a guess. The data that does go in is pulled from diligence extractions that already exist. Both instructions close the data-gathering step of material-contract-schedule, a skill that Anthropic publishes in the corporate-legal plugin of its claude-for-legal repository.